The AI security server is what you build when you integrate with Inference hooks. It runs as an HTTPS service, and Anthropic is its caller. For every governed request, it gets a signed `POST` that holds the conversation transcript and must reply with an allow or deny verdict. When file checks are on, file frames reach it in the same manner. Only Claude Enterprise organizations have access to Inference hooks.